**The PeekMessage loop in Zoom Windows SDK authentication**

The `PeekMessage` loop processes pending Windows messages while an app waits for Zoom SDK callbacks such as `onAuthenticationReturn`, the callback that reports the authentication result. The Windows authentication guide of the Zoom plugin for Claude labels this step critical, both in its flow sequence and in a code comment. The loop removes each message, translates it and dispatches it:

```cpp
// CRITICAL: Process Windows messages for SDK callbacks!
MSG msg;
while (PeekMessage(&msg, NULL, 0, 0, PM_REMOVE)) {
    TranslateMessage(&msg);
    DispatchMessage(&msg);
}
```